Viktor, a DevOps engineer, approved his web browser and terminal for screen control in Claude Desktop's Code tab. He expected Claude to fill in web forms and type commands there, but it does neither, and he suspects a bug.

The limit is deliberate. Computer use, the feature that lets Claude open apps and control the screen, assigns each app an access tier, meaning the level of control that Claude gets. Browsers are capped at view-only. Terminals and IDEs are capped at click-only. Tiers are fixed by app category and can't be changed.

These caps push Claude toward the dedicated tool even while computer use is active. For Viktor's shell commands that tool is Bash, and for browser work it is the Browser pane or Claude in Chrome, when one is available.